Which figure belongs in the write-up after an eval-driven search has made a Claude-powered app cheaper? The scores that picked each round's winner are too optimistic, because three choices were made in sequence and every one was scored on the same data that selected it. The figure to publish comes from a last run of the complete configuration, held to the quality-band, cost-margin and mechanism gates that each individual change had to clear. That run is the final joint confirm, Step 5 of the search.